**Q: Still waiting on EFS approval. What can I install meanwhile, and when does the bucket tooling show up?**

The Terraform module that creates your buckets arrives from your Anthropic account team once you're approved as a platform for Enterprise Frontier Safeguards (EFS, in beta) on Claude models on Google Cloud (Google managed).

While you wait, get four tools ready: Terraform 1.9 or later, `jq`, the `ant` CLI, and the gcloud CLI signed in with `gcloud auth login`.

When the download lands, unpack it into a `module` folder:

```bash
mkdir module && tar -xf download.tar -C module
```

Then check the files the way `module/cms-setup/README.md` describes before you build storage from them.